# Prompt review: asking Claude Cowork for a decision record

A teammate wants Claude Cowork to turn a long pricing thread into an entry in the team's decision log, the running file that records outcomes. Their first draft reads:

```
Summarize this thread and add it to the log.
```

**Review comment 1: no request for the outcome.** A summary can retell the whole debate. The words "actually decided" tell Claude to skip the deliberation and return the outcome, owners and open questions without the back-and-forth.

**Review comment 2: no owners or dates.** Require "who owns each next step with the date they committed to". That phrase converts vague agreement into accountable line items that someone can follow up on.

**Review comment 3: disagreement is not requested.** Ask for what is "still open or contested". The entry then doesn't paper over disagreement, and the team can see exactly which points still need a call.

**Review comment 4: no trail.** Have Claude link each item to where it came from, either the thread permalink or the email chain in the working folder. Every line of the entry is then a single click from the conversation that produced it.

The prompt suggested in Claude Academy's "Thread to decision doc" use case resolves all four comments:

```
Tell me what was actually decided, who owns each next step with the date they committed to, and what's still open or contested. Append it to the decision log: decision, owners, open questions, links back to the source messages. No commentary, just the record.
```